Hiring a warehouse associate, Priya pauses over three applications. One shows two years without work, one is full of typos, and one has a cover letter by someone whose first language isn't English. She asks whether any of this lowers their rank.

The hiring-screener skill in Anthropic's small-business plugin excludes all three from scoring, with conditions on two of them. Its fair-screening reference says employment gaps come from caregiving, illness, immigration or layoffs and are "Not evidence of anything." Resume formatting and typos beyond job relevance are a proxy for schooling, and they count only if the job requires written output. Accent or ESL (English as a second language) markers in a cover letter are protected, and unrelated unless the role is language-specific.

Priya's warehouse post asks for no written output and isn't language-specific, so Claude is told to leave those details out of the ordering.